How can a small local startup hold its own against global technology companies? A founder in Osaka is drafting a pitch deck and wants a precedent for that question. One comes from WRTN, a Claude customer that bundles AI services for consumers in South Korea and Japan, a role known as an aggregator.

In Anthropic's case study, WRTN co-founder Djay Lee described the pattern behind the strategy: "In the last couple of decades in Korea, Japan, and the broader Asian market, we've seen local tech startups outcompete big techs by aggregating and localizing services and creating high loyalty customers in a dense population." The recipe in Lee's account has three parts: gather services in one place, localize them, and build loyal customers in densely populated areas. The founder cites it as Lee's observation.